Inventing a lesson without telling the teacher is ruled out when Claude cannot get at the English language arts lesson it was asked to differentiate. The prescribed response is to state the problem plainly and request the material again: a re-share after an unreadable upload, or pasted text or an uploaded file after a URL fetch that failed or brought back unusable content. These instructions come from the ELA reference file of Anthropic's `k12-lesson-differentiation` skill.